The data plane of Claude Managed Agents is its sessions, the stateful interactions with an agent that produce event streams. They are dynamic, so application code drives them through the SDK, for instance in Python:

```python
session = client.beta.sessions.create(
    agent=AGENT_ID,
    environment_id=ENVIRONMENT_ID,
)
```

The two IDs in that call refer to control-plane resources. Agents and environments are relatively static, and the recommendation is to manage them with the `ant` CLI as version-controlled files.